**Q: Some rows in my claude-for-manufacturing workbook say `proposed_normalization`. Those have been cleaned up and joined already, haven't they?**

They have not. In the consolidated dataset that the `data-consolidate` skill emits, `join_status` is a required enum with five values: `matched`, `unmatched`, `normalized`, `duplicate` and `proposed_normalization`. The last one marks a row that matches only once a proposed fix is approved. Such fixes belong to mismatch classes 2 to 5, out of the eight classes that the plugin uses to label join failures. On a yes, the row's status becomes `normalized`. Until that approval is given, the contract states that the row is not joined.